The `environment_id` value in Claude Managed Agents points a new session at an environment, the reusable template that its container is configured from. A session cannot be created without it, so the environment has to exist first. With the TypeScript SDK, which adds `managed-agents-2026-04-01` automatically, an environment is created through the beta namespace:

```ts
const env = await client.beta.environments.create({
  name: "my_env",
  config: {
    type: "cloud",
    networking: { type: "limited", allow_package_managers: true, allow_mcp_servers: true },
  },
});
```

The ID of that environment is what the session creation request supplies as `environment_id`.